The demand-draft skill in the claude-for-legal litigation-legal plugin ends, after the letter draft and post-send checklist are written, with a materiality check. It assesses the demand's materiality by heuristic and offers to create a matter. If the user says yes, the skill hands off to `matter-intake`, passing along pre-populated fields.